# Tutorial: Assembling a First Skill Bundle for the Claude API

This tutorial builds a custom Agent Skill, a directory that contains a `SKILL.md` file and whatever scripts or resources support it.

**Create the directory.** Make a folder called `financial_skill/`. Put `SKILL.md` at its top level and place any helper scripts alongside it.

**Write the frontmatter.** `SKILL.md` needs two YAML fields:

```yaml
---
name: financial-skill
description: Helps analyze quarterly financial data.
---
```

The value `financial-skill` qualifies because it uses only characters from the allowed set (lowercase letters, numbers, hyphens), fits within 64 characters, and avoids the reserved words `anthropic` and `claude`. A value like `Financial_Skill` breaks the character rule twice. The `description` must contain text and stop at 1,024 characters. Keep XML tags out of both fields; `<b>Helps analyze data</b>` is not a valid description.

**Decide on a display name.** A second label, `display_name`, is optional. Leave it out and it derives from `name`. Supply one, such as "Quarterly Finance Helper", and it may run to 255 characters without having to be unique in the workspace.

**Pick an upload route.**

- Directory: `files_from_dir()` (Python SDK), `Upload::from_dir()` (Rust SDK) or `ant apply` (CLI).
- Individual file objects: the attached file name identifies each one, set with the `;filename=` suffix in cURL or a file name argument in an SDK.
- Zip archive: run `zip -r financial_skill.zip financial_skill/`.

That archive wraps everything in one enclosing folder with `SKILL.md` at its top, which is one of two permitted positions. The other is the root of the upload.